A site reliability lead hears that one of her team's automated jobs holds a token with organization administrator scope, and she asks whether that alone lets the job do anything an administrator could. The documentation of the `anthropic_service_account` data source in the Anthropic Terraform provider says it does not. In describing the `organization_role` attribute, it states: "A token with `org:admin` scope can do only what the service account's roles allow." The roles of the service account, the named non-human identity behind the job, set the limit. She can see the org-level role by reading `organization_role`, which is either "admin" or "developer". If she wants to look at how the scope is granted, the same documentation points her elsewhere: rules granting `org:admin` are managed in the Console.